What happens if a request says nothing at all about reasoning? A developer adding Claude Mythos Preview to a chemistry homework helper asks this after an attempt to turn reasoning off was refused.

The refusal itself answers the question. When a Claude API request sends the `thinking` type `"disabled"` to Claude Mythos Preview, the 400 `invalid_request_error` states: `Thinking defaults to adaptive mode when not specified; use "thinking.type.enabled" with "budget_tokens" for extended thinking.`

By that message, the model offers two routes. A request without a `thinking` field runs with adaptive thinking. A request that wants extended thinking sets the type to `"enabled"` and includes `budget_tokens`.

Neither route turns thinking off, since Claude Mythos Preview always thinks. For quick questions such as a molar mass, the helper should omit `thinking` and lower `output_config.effort`.